Python code that still imports `ClaudeCodeOptions` needs editing when it moves to version 0.1.0 or later of the Claude Agent SDK. That release renamed the type as a breaking change, and every import and type reference had to switch to the new name, `ClaudeAgentOptions`. The older form and its replacement compare as follows:

```python
# Before
from claude_agent_sdk import query, ClaudeCodeOptions
options = ClaudeCodeOptions(...)

# After
from claude_agent_sdk import query, ClaudeAgentOptions
options = ClaudeAgentOptions(...)
```